A freelancer building a recipe-site migration agent wants two reactions to failure: show Claude Code's explanation when there is one, and log the exit code when the process just dies. She wrote two handlers, but only the first ever runs.

In the Python Claude Agent SDK, `ResultError` means that the Claude Code CLI reported an error result before exiting, while a bare `ProcessError` means a nonzero exit without one. `ResultError` subclasses `ProcessError`, so `except ProcessError` catches both. To handle them differently, the `except ResultError` clause goes first:

```python
try:
    ...  # code that runs the agent
except ResultError as error:
    print(error.data)
except ProcessError as error:
    print(error.exit_code)
```

A single `except ProcessError` is enough when both cases get the same treatment. Before `claude-agent-sdk` 0.2.140, error-result exits were raised as a plain `Exception`.